Before any step runs, the user decides how far the workflow should go by answering the prompt "Please select an option (1, 2, or 3):". Entering 1 sets `execution_mode = "research_only"` and limits the run to Steps 0-1. Entering 2 sets `execution_mode = "full_protocol"` for Steps 0-5, and entering 3 exits. Claude is instructed to halt at this menu until a choice arrives. The menu is the startup screen of the clinical-trial-protocol skill, which generates protocols for medical devices or drugs and lives in Anthropic's anthropics/healthcare repository on GitHub.